Rollout strategy is the thing to change on a Helm install of the Claude Enterprise MCP tunnel stack in one situation: when you must run at the tunnel client limit. It comes up when you deploy changes. A new route or a new setting is deployed by applying a change to the install, and at the limit, Helm installs need the rollout strategy changed for that.